During a traffic spike, an application on the Claude API can use up the tokens per minute that its organization committed to for prioritized service. The requests over that amount are moved to the standard tier, where the API prioritizes them alongside all other requests, and the move happens automatically. This is the fallback behavior of Priority Tier, the legacy service tier that places requests ahead of others. It is relevant only to organizations still under a Priority Tier commitment, which Anthropic no longer offers for purchase.